**Freeing, inspecting, or emptying context in a Claude Code cloud session**

A long Claude Code cloud session has three commands for handling its context window, provided the session isn't one of a project's threads. To see what the window holds right now, run `/context`. To recover space by having the conversation summarized, run `/compact`, optionally with a focus such as `/compact keep the test output`. To begin again with empty context without leaving the cloud session, run `/clear`.